Picture one delegation inside a coding agent. Claude Fable 5.1, acting as lead, hands off a task and gets control back at once, because the launching tool returns without delay. It edits other code in the meantime. When the subagent's output is ready, that output arrives in a subsequent `user` message. If the lead wants to pause for the output, it calls a different tool made for waiting. An immediately returning start tool, later `user` message delivery, and a separate wait tool are the three pieces that keep the lead working while subagents run.